# Seo Pop plugin for Claude: questions and answers

**What is Seo Pop? I saw the name while browsing plugins for Claude.**

Seo Pop is a plugin listed in the Claude marketplace, at claude.com/marketplace/plugins/seo-pop. Its listing describes it as "SEO and AI search for one site or many." SEO stands for search engine optimization, the work of improving how a website shows up in search results. AI search, in this listing, takes in how a brand is mentioned in ChatGPT, Gemini and Perplexity. The plugin is presented for people working on a single website as well as for those who handle several, and the marketplace page carries an "Add to Claude" button.

**I do SEO for a handful of client sites, and these days they all ask whether chatbots mention them. Am I right that Seo Pop only handles the classic things like keywords and backlinks?**

No, the Claude marketplace listing for Seo Pop goes further than that. Keywords and backlinks (links from other sites to yours) are on it, together with site audits, competitors, rank tracking and content briefs. The listing also names mentions in ChatGPT, Gemini and Perplexity, which is the question your clients are raising. Two more items close the list: Business Profile and Maps rank grids. Having several clients fits the description too, since the listing presents Seo Pop for one site or many.

**Seo Pop is a connector plus a skill, correct?**

Correct. Under "What's included," the Claude marketplace page for Seo Pop shows two components, and their names differ only in spelling. The first is the connector, written Seo Pop, whose entry says that it connects to seopop.io. The second is the skill, written seo-pop in lowercase with a hyphen, whose entry is a description of when to use it: when the user asks about a website's SEO or AI search presence. The plugin as a whole shares the connector's spelling, Seo Pop.

**I'm new to this. What sort of thing would I have to ask Claude for the seo-pop skill to be relevant?**

Ask about a website's SEO or AI search presence. The seo-pop skill, which comes with the Seo Pop plugin in the Claude marketplace, is meant for requests on that subject. Its description gives these cases: site audits, keywords, backlinks, competitors, Google rankings, content briefs, and brand mentions in ChatGPT, Gemini and Perplexity. A request for an audit of your site would match it, and so would a question about where your pages rank on Google, a request for a content brief, or a question about whether Perplexity mentions your brand.